A cost analyst is told that per-developer billing is now switched on for Claude apps gateway, but he doesn't know what to look for in AWS, and his usual report still shows no names.

The administrator set `assume_role` with `session_name: email` on the gateway's Amazon Bedrock upstream, a feature that needs a gateway running Claude Code v2.1.281 or later. With it, the gateway assumes the designated IAM role once per developer per hour and uses the developer's email as the session name. That developer's requests then arrive at AWS under this principal:

```
arn:aws:sts::<account>:assumed-role/<role>/<email>
```

The email at the end of the ARN tells developers apart. To see spend broken out by these principals, the analyst needs an AWS billing export that includes IAM principal data. AWS's page on IAM principal cost allocation explains how to enable it and which billing tools display it.